# Worked Example: Customer Economics for a Hypothetical SaaS Target

This example applies the formulas and benchmarks of the unit-economics skill from the private-equity plugin in Anthropic's anthropics/financial-services repository. The company and its figures are invented for illustration.

**CAC.** Customer Acquisition Cost is total sales and marketing (S&M) spend divided by new customers acquired. Spending $6.0M to win 200 customers gives a CAC of $30,000.

**LTV.** Lifetime Value is (ARPU × Gross Margin) / Churn Rate, where ARPU is average revenue per user. With annual ARPU of $20,000, a 75% gross margin and 12.5% annual churn, LTV is $120,000.

**LTV:CAC.** The ratio is 4x. That clears the skill's target of more than 3x for healthy businesses and rates as good. Best-in-class requires more than 5x, and under 2x is concerning.

**CAC payback.** This is the number of months needed to recover acquisition cost. A 16-month payback would rate as good (under 18 months), missing best-in-class (under 12 months) and staying clear of concerning (over 24 months). These are blended figures, and the skill also calls for a breakdown by enterprise, SMB and mid-market customers.

**SaaS Magic Number.** Net new annual recurring revenue of $4.5M divided by prior-period S&M spend of $5.0M is 0.9x, above the 0.75x benchmark.

**SaaS Rule of 40.** A 30% growth rate plus a 15% EBITDA margin (earnings before interest, taxes, depreciation and amortization) totals 45%, above the 40% benchmark.

EBITDA is also the last stage of the skill's margin waterfall: Revenue → Gross Profit → Contribution Margin → EBITDA. Alongside it, the analysis covers the fully loaded cost to acquire, serve and retain a customer, plus gross margin by stream (subscription, services, other). Professional services revenue is evaluated separately, since it is not recurring and its margins are typically lower.